**Q: `organization_id` is optional when looking up a Connector Request Block in the Claude API, so I can always skip it, can't I?**

Not always. A key that has no organization of its own must pass the `organization_id` query parameter on every call to `GET /v1/organizations/connector_request_blocks/{directory_connector_id}`, the endpoint that retrieves the block stopping members from asking for one directory connector. Supply the organization's UUID or its `org_`-prefixed ID. A value in neither form returns a 400.

Calls also need the header `anthropic-beta: ce-connectors-2026-09-16`. The endpoint is part of the Connectors API, a beta for Claude Enterprise organizations only that is unavailable to Claude Platform (Claude Console) organizations and to organizations with HIPAA readiness enabled.